**What does Claude Code's telemetry record each time a tool finishes running?**

Claude Code's OpenTelemetry export logs an event named `claude_code.tool_result` (its `event.name` is `"tool_result"`) when a tool completes execution. The event carries `tool_name`, the name of the tool, and `success`, which holds the string `"true"` or `"false"`. Execution time appears in `duration_ms`, measured in milliseconds. Two size fields are both in bytes: `tool_input_size_bytes` is the size of the JSON-serialized tool input, and `tool_result_size_bytes` is the size of what the tool returned. For MCP tools, `mcp_server_scope` identifies the MCP server's scope. A tool call that was rejected does not produce this event at all.